The header of the claude-api skill's full eval report viewer states how many variants it loaded, and that count exposes misnamed directories. The viewer reads only variant directories called `baseline` or `v<N>`, where `<N>` is a number, and skips any other name without a warning. After a run of baseline plus one variant, a header reading "1 variant" means one directory was dropped this way. Rename it to an accepted name and rebuild the report.